Anyone who wants to implement a feature with the Zoom Video SDK for Web has a suggested starting point in the Zoom plugin for Claude (partner-built, in the anthropics/knowledge-work-plugins repository). The plugin's video-sdk/web skill marks one document "START HERE!" for feature work, treats it as the key to the whole SDK, and closes with "Read it first!". That document is SDK Architecture Pattern, found at `concepts/sdk-architecture-pattern.md`.